**Checking whether a `REVIEW.md` edit helps code review**

After you edit `REVIEW.md`, you may want evidence that Claude Code's `/code-review` command does better with the new version. Pull requests from your own history can serve as the test: since Claude Code 2.1.347 there has been a command that tries `/code-review` on them and shows if the edit helps. That command, released in beta for paid Claude plans, is this one:

```
/eval-builder
```